A developer working on Claude Platform on AWS doesn't send an Admin API key or a key with the `read:analytics` scope to retrieve usage and cost data. The same holds on Claude Models on Google Cloud (Anthropic managed). Each of these cloud platforms supplies its own credentials, and those are what authenticate requests to the Usage and Cost Analytics API, which is in beta.